**`printf` and `tee -a` for the `synthetic.conf` entry**

`printf` piped into `sudo tee -a` writes the `/etc/synthetic.conf` entry that memory stores in Claude Managed Agents self-hosted sandboxes (beta) need on macOS:

```bash
printf 'mnt\tSystem/Volumes/Data/mnt\n' | sudo tee -a /etc/synthetic.conf
```

The entry maps the name `mnt` to the directory containing `memory`. Its `\t` produces the tab that the file requires between the two columns. The command creates the file if none exists and prints the line it added. Inspect the file first with `cat -et /etc/synthetic.conf`, and run the command a single time, since each run appends one more line.